Priya maintains a community library for building Model Context Protocol (MCP) servers and clients. Her users keep pasting the same helper code to publish folders of agent instructions and to fetch them again, and she wonders whether the library should absorb that work.

SEP-2640, the MCP Skills Extension proposal (created 2026-04-23, status Final), recommends that it should. A skill is a directory with at least a `SKILL.md` that gives an agent workflow instructions, and each of its files is served as an MCP resource. The proposal's implementation guidelines, which are recommendations and not part of the normative specification, say SDK maintainers SHOULD offer convenience wrappers that express those resource operations in skill terms.

Priya can keep each wrapper thin: one underlying protocol call with a fixed URI pattern. Server authors get an ergonomic way to declare skills, and client authors get an entry point they can discover.